To get a weekly sales summary out of an agent, the developer of a retail analytics tool has it print the whole report into its chat reply, then scrapes the text back out with a regular expression.

Claude Managed Agents (beta) has a direct route for generated files. Files that the agent writes to `/mnt/session/outputs/` during a session, meaning one run of the agent, can be retrieved through the `/v1/files` endpoints. The developer asks the agent to save the report in that directory, lists the session's files, and downloads each one by its file ID.

```bash
# 1. List
curl "https://api.anthropic.com/v1/files?scope_id=$SESSION_ID" \
  -H "x-api-key: $ANTHROPIC_API_KEY" \
  -H "anthropic-version: 2026-10-21" \
  -H "anthropic-beta: managed-agents-2026-04-01"

# 2. Download
curl "https://api.anthropic.com/v1/files/$FILE_ID/content" \
  -H "x-api-key: $ANTHROPIC_API_KEY" \
  -H "anthropic-version: 2026-10-21" \
  -o downloaded_file.txt
```